**Can we send all of Claude's web page fetches through our own MCP server in Claude Desktop on 3P? And will our egress allowlist still apply?**

You can route them. Setting the `replacesBuiltinTools` object on a remote entry in `managedMcpServers` makes Claude's web fetch get every page through a tool of that server.

```json
"replacesBuiltinTools": { "WebFetch": "fetch_page" }
```

Here `fetch_page` stands for your server's tool name. Put this object on one server only, because setting it on more than one turns web fetch off.

Your allowlist will not govern those fetches. The server decides what it reaches, and neither `allowedEgressHosts` nor the sandbox limits it. Any restriction you expected from those two controls has to be handled another way, such as on the server itself.